Hana's plugin works only on recent Claude Code releases, and she has been stating the minimum version in a chat message whenever someone asks.

She can declare it in the plugin's entry in `marketplace.json`, the file that defines a Claude Code plugin marketplace. The `engines` object gives the Claude Code versions the plugin works on, written as a semver range under the `claude-code` key:

```json
"engines": { "claude-code": ">=2.1.400" }
```

The field requires Claude Code v2.1.323 or later.

Before adding it, Hana should check what her users run. Claude Code v2.0.15 through v2.1.75 reject the whole `marketplace.json` when any entry has `engines`, so a single use would affect every plugin in the catalog for those users. To keep the marketplace working on those versions, she has to omit `engines` from every entry.